**How do I see which service accounts belong to a workspace in the Claude API?**

Call the List Service Account Workspace Members endpoint, which is part of the Claude API's beta organization API. It is a GET request on the workspace's service accounts path:

```
GET /v1/organizations/workspaces/{workspace_id}/service_accounts
```

Put the ID of the workspace you are interested in where `{workspace_id}` appears; the path takes no service account ID. For authentication, the request needs an OAuth access token with the `org:admin` scope, obtained from `ant auth login --scope org:admin` or from a workload identity federation rule. Admin API keys are not accepted by this endpoint.